**Q: So Bluenote runs everything on Claude and nothing else, correct?**

Not quite. Bluenote, which builds AI agents for life sciences organizations, uses model orchestration, meaning that it works with several models and directs each task to one of them. CTO and Founder Katsuya Noguchi said in Anthropic's case study: "We support a suite of foundation models behind the scenes and use smart routing to pick the best model for each task." Claude holds the default position for particular kinds of work. In Noguchi's words, "Claude is our default for high-stakes regulatory and compliance documentation." It is also Bluenote's default model for scientific, technical reports.